The draft FAQ for a dairy cooperative's internal help bot says, "If you are refused more Claude budget, wait until next month to try again." The developer guessed at that waiting time, and the guess is wrong. On Claude Enterprise, a member asks for a higher limit by clicking **Request more usage** in claude.ai, which creates a spend limit increase request that admins handle through the Spend Limits API. A member has at most one `pending` request at a time, and only a `pending` request blocks a new one. Someone whose request was `denied` can send another right away. The bot's answer for managers needs a line too: `denied` is terminal for that request, but an admin can still raise the member's spend limit directly at any time, which `POST /v1/organizations/spend_limits` does with a per-user override.